`secret_value_wo`, under `auth.environment_variable` in the Anthropic Terraform provider's `anthropic_beta_vault_credential` resource, is the sensitive, write-only secret substituted into the agent's outbound requests. It is never returned in responses. Terraform never stores it and so cannot tell when it changes. Its companion `secret_value_wo_version` can be set to any number and must be changed whenever the secret changes. That change sends the configured `secret_value_wo` to the API in place, while the version number itself is not sent.

```terraform
auth = {
  environment_variable = {
    secret_name             = "EXAMPLE_SECRET"
    secret_value_wo         = "example-secret-value"
    secret_value_wo_version = 1
  }
}
```